**Getting a PDF summarized in Claude Desktop**

*New here. I have a long PDF report and don't want to paste it in page by page. Can Claude Desktop on Claude for Government read the file itself?*

Yes. Claude reads files that you attach, such as PDFs and text files. Use the plus button to add your report, then type a request such as asking for a summary. If you are on a Claude Desktop version before version 4 and see a choice between Chat and Cowork, choose Chat, which is the one for attached files. Version 4 or later has a single message box, so there is nothing to choose first.